**Model calls succeed, but anything under `/v1/organizations/` gives me a 403 on Claude Models on Google Cloud (Anthropic managed). I have `roles/claude.user`. Why?**

Your role is too narrow for those paths. Routes starting with `/v1/organizations/` are organization-level routes, and they need `roles/claude.admin`.

More generally, a 403 on Claude Models on Google Cloud (Anthropic managed) can originate with Google, so two checks come first. Confirm that `claude.googleapis.com` is enabled on the project. Then confirm that the calling identity holds `roles/claude.user` or `roles/claude.admin`, with the admin role required for organization-level routes. If both check out, move on to the Claude API's general causes of 403 Forbidden. Note too that most of the Admin API isn't offered on this platform.